**Q: What exactly is "Claude Platform on AWS"? I have an AWS account and want Claude, but I can't tell who runs what.**

Claude Platform on AWS lets you reach the full Anthropic platform through your AWS account. That includes the Messages API, Agent Skills, code execution and beta features. Anthropic operates the service, and the Claude models run on Anthropic-managed infrastructure.

AWS contributes three things: the authentication layer (SigV4 request signing or an API key), access control based on IAM, and billing integration through AWS Marketplace. It is a commercial integration, so access and billing go through AWS while Anthropic runs the platform behind them.